Tool search became on by default behind a custom `ANTHROPIC_BASE_URL` in Claude Code 2.1.304 (October 19, 2026). The change applies to sessions that send their requests to a gateway through a custom base URL. It came with a fallback: when the gateway answers with a 400 or a 422, Claude Code retries the request without tool search.